A skill in a Claude Code plugin may need a helper program that users do not have, and asking them to install it is unnecessary. The plugin can carry the executable itself, and both Claude and the skill's instructions can run it by name. This works because Claude Code places one plugin folder on the `PATH` of the shell where it executes commands, for as long as the plugin is enabled. That folder is `bin/`.